Travelers type "When's the next train?" into a rail timetable assistant without naming a station. The lookup function lists the departure station as a required parameter, and the developer wants to know whether Claude will ask for it or fill something in.

The answer differs by model family. When a prompt lacks the information for a tool's required parameters, Claude Opus is much more likely to notice the gap and ask the user. Claude Sonnet might ask too, especially when it is prompted to think before it outputs a tool request, but it might also infer a reasonable value and make the call.

If clarifying questions matter most, Claude Opus is the likelier source of them. On Claude Sonnet, prompting it to think first helps. Neither outcome is guaranteed, particularly with more ambiguous prompts and less capable models.